Seventy-two hours, counted from the moment of becoming aware of a personal data breach, is the time allowed for informing the supervisory authority. A second duty applies when the risk is high: the people affected have to be notified without undue delay. The `compliance-check` skill, found in the legal plugin of the anthropics/knowledge-work-plugins repository, gives these as the breach notification rules of the General Data Protection Regulation (GDPR).